**I'm new to administering Claude Enterprise. We built a skill we want everybody to have from day one. How do we do that, and can people opt out?**

Use Owner provisioning. An Owner uploads the skill, which is a packaged set of instructions, scripts, and resources for Claude, and it lands in the skills list of every member already switched on. Individuals can opt out: any member may toggle it off for themselves. Adding or removing a provisioned skill is restricted to Owners and to anyone whose role has Libraries set to "Can manage". Keep in mind that members can't use any skill until both Skills and the Cloud code execution and file creation setting are turned on in Organization settings.